**I've got 0-to-1 positions from Claude's pixel output. What do I multiply them by?**

Multiply by the width and height of the surface you are acting on. Relative coordinates, obtained by dividing Claude's returned pixels by the resized dimensions of the image it processed, can be applied to the original image, a full-resolution scan, or a screen.

Screens add one condition. On HiDPI displays, screenshot pixels differ from the logical coordinates, so you also divide by the display scale factor. With a 2880×1800 screenshot and a scale factor of 2, the Python looks like this:

```python
rel_x, rel_y = 0.5, 0.25
scale_factor = 2
print((rel_x * 2880 / scale_factor, rel_y * 1800 / scale_factor))  # (720.0, 225.0)
```

For an image or scan, the multiplication alone gives the position.